**Questions from a Messages API developer starting on Claude Managed Agents**

*Where do I put the model and system prompt?*
They go on an agent, a persisted, versioned configuration created with `POST /v1/agents`. A session, which is one stateful interaction with that agent, points to it by ID, and no session can exist until the agent does. A session can override `model`, `system` or `tools`, but only for itself.

*Do I nest the configuration under an `agent` key when creating it?*
No. The request body is flat, so `model`, `system` and `tools` sit at the top level:

```json
{"name": "Release notes writer", "model": "claude-opus-5-6", "system": "Draft release notes from commit logs."}
```

*Do I create a fresh agent on every call?*
An agent is a lasting resource and not a per-run parameter. Call `agents.create()` once during setup, keep the ID in config, an environment variable or a database, and call `sessions.create()` with that ID on each invocation. When the configuration changes, update the same agent in place.

*Which tool handles which part?*
The recommended division is "CLI for the control plane, SDK for the data plane." Agents and environments (templates for provisioning the container where tools run) are relatively static and are managed with the `ant` CLI. Sessions are dynamic, and your application drives them through the SDK.

*Is a session budget the same as `task_budget`?*
They are different features. On the Messages API, `task_budget` is counted in tokens and is advisory: the model uses it to pace itself within one agentic loop. A Managed Agents session budget is counted in dollars, covers one session and is a hard cap that the platform enforces. Its amount is an integer string in cents, so `"500"` means $5.